**Inspecting a shell command from a hook**

A Claude Code hook, a handler that runs automatically at a lifecycle event, can inspect a Bash call such as `npm test`. The command text sits in `tool_input`, next to its description, timeout and background flag. The tool is named in `tool_name`, and the call's ID is in `tool_use_id`. These three fields are event-specific, and a `PreToolUse` hook receives them in addition to common fields like `session_id` and `cwd`.

```json
{
  "tool_name": "Bash",
  "tool_input": {
    "command": "npm test",
    "description": "Run test suite",
    "timeout": 120000,
    "run_in_background": false
  },
  "tool_use_id": "toolu_01ABC123..."
}
```